**Our logging already records token counts from plain Claude API calls. Do we need a different code path once the requests include tools?**

Not for token counts. The response to a Claude API tool use request includes both input and output token counts in its `usage` metrics, as the response to any other API request does.

A client tool, which runs in your own application, involves more than one request. In the first response, Claude returns a `tool_use` block. A second request sends your `tool_result` block back so that Claude can answer. Each response reports its `usage`, so log both. Some server tools, which run on Anthropic's infrastructure, also add usage-based charges on top of tokens: web search and code execution each have their own rates.